**Must history be re-verified after a key change?**

One new-key checkpoint and one proof are enough. When Anthropic rotates the key that signs the Access Transparency transparency log (beta), verify a checkpoint bearing the new key's signature, then verify that it extends the checkpoint you had saved. Earlier entries are covered as well, since a checkpoint commits to the entire history. Your saved checkpoint remains a valid place to begin, whichever key signed it. The link between the two checkpoints is called a consistency proof.